Seating charts for weddings get long, and an event planner's Go app has Claude pass a whole chart to a save tool. The developer worries about the day a response runs out of room in the middle of that call: would half a guest list overwrite the good one?

With the tool runner in the Anthropic Go SDK (`BetaToolRunner`, the beta helper that executes tools and loops automatically), it would not. `max_tokens` is the cap on a response's length, set in Go through the `MaxTokens` field, for example `MaxTokens: 16000`. When that cap cuts off a tool call, the runner doesn't run the truncated call, so the save handler never executes with the partial chart.

The chart also isn't saved in that case, which the app should account for. This protection is a feature of the runner; in a manual loop, checking `StopReason` and executing tools is your code's job.